When a Zoom integration needs everything in the classic OAuth scope `chat_channel:write` and more, one scope extends that list. It adds getting and updating a channel's retention policy, listing the account's public channels, listing a mention group's members, and three group APIs: Invite channel members (Groups), List channel members (Groups) and Remove a member (group). In the Zoom plugin of Anthropic's knowledge-work-plugins repository, this scope is described as "View and manage all users' team chat channels" and named `chat_channel:write:admin`.